**Showing your organization's name in Claude Desktop on 3P**

If the sidebar and announcements show the inference provider's name, or no name at all, the organization's own name has not been configured. Admin Console deployments get it filled in automatically; other deployments set the string key `deploymentDisplayName`. For an optional extra detail following that name in the account-menu header, there is a second string key, which the Admin Console does not offer: `deploymentDisplaySubtitle`. Version 1.24012.0 is the first to support either one.